Ramp has implemented many layers of defense for its agents, with safeguards at various levels of the stack, and will continue adding them, CTO Rahul Sengottuvelu said on Office Hours with Boris Cherny. In his account, the number of layers is what allows Ramp to move faster and grant agents more agency and more access. He summed up the principle as doing everything possible, at every part of the stack, "to give the model what it needs, but nothing more."